Realtime charting of a Zoom Probe SDK network diagnostic needs data while the run is still going. The Zoom plugin in Anthropic's knowledge-work-plugins repository addresses this in the notes to its Comprehensive Network Diagnostic Pattern example: "Use stats callback for realtime charting; keep callback lightweight." The function meant is the one passed as the last argument to `prober.startToDiagnose`, which is handed `stats` objects as the diagnostic proceeds and is known as the stats callback.